On Monday, users of a film-festival guide reopened weekend conversations about the screening schedule, and their follow-up questions came back as errors. The schedule PDF had been uploaded on Friday with a two-day lifetime.

That lifetime explains the symptom. In the Claude Files API, `expires_in_seconds` sets when an uploaded file expires, and a Messages API request that references an expired file fails. The saved conversations still contained a content block with the old `file_id`.

Since an expiry can't be changed after upload, the repair is to upload the schedule again and put the new ID in those requests. In the Python SDK, the app can store the expiry time beside the ID and compare it with the clock before sending:

```python
schedule = client.files.upload(
    file=Path("schedule.pdf"),
    expires_in_seconds=604800,
)
print(schedule.id, schedule.expires_at)
```